# Hooks in the Claude Automation Recommender

The claude-automation-recommender skill, part of the claude-code-setup plugin in the GitHub repository anthropics/claude-plugins-official, analyzes a codebase and recommends Claude Code automations. One of its categories is hooks, which it describes as automatic actions on tool events. The skill is read-only: it suggests hooks but does not create them.

Its hook recommendations fall under two events. PostToolUse hooks handle work that follows an edit. A project with Prettier configured is pointed to a hook that auto-formats on edit, and one with ESLint or Ruff configured to a hook that auto-lints on edit. TypeScript projects get type-checking on edit, and the existence of a tests directory leads to a hook that runs the related tests.

PreToolUse hooks serve as protection. When `.env` files are present, the skill recommends blocking edits to them, and when lock files are present, it recommends blocking lock file edits. For security-sensitive code the recommendation is to require confirmation rather than to block.

The skill's report template names `.claude/settings.json` as the place where hooks go. Other automation types have their own locations: skills in `.claude/skills/[name]/SKILL.md` and subagents in `.claude/agents/[name].md`.

The same settings file holds the permissions for hooks. The skill says to configure allowed tools there, and its example lists them under `permissions.allow`:

```json
{
  "permissions": {
    "allow": ["Edit", "Write", "Bash(npm test:*)", "Bash(git commit:*)"]
  }
}
```

This example allows the Edit and Write tools along with two Bash entries, one for `npm test` and one for `git commit`.